**Glossary: five identifiers you meet around Claude's preserved thinking**

On Claude models with preserved thinking, such as Claude Opus 5.6 and Claude Haiku 5.5, a change to the system prompt, the tools or an earlier message can invalidate the thinking that follows it. The request then fails the *prefix check* and can come back with a 400 error. The names below appear when you work around that check.

**`"drop_block"`.** An option for an assistant turn that survives after your own code has summarized or cut the older turns. You either send `"drop_block"` or strip the thinking out of that turn yourself before the request goes out. Both are valid answers to the same problem.

**`thinking-binding-controls-2026-08-01`.** The beta value, carried in the `anthropic-beta` header, that pairs with the `thinking.block_binding` setting. The two travel together. If an intermediary deletes the header but still forwards the setting, the Claude API answers with a 400 error.

**`input_transformations`.** An array that any library, proxy or gateway should return to whoever made the call. Thinking blocks with empty text belong in the same category: return them too. An empty-text block is still complete, since its `signature` holds the reasoning in encrypted form.

**`prefix_mismatch_behavior`.** A setting that authors of libraries, proxies and gateways should set to `"error"` in their tests. That value raises the error on every model with preserved thinking, so a test run catches history rewrites whichever of those models it targets.

**`file_id`.** One of two alternatives to sending a file by URL; base64 data is the other. Pick one of them when the content hosted at an address might change during the conversation, and use it from the very first request.